Legal Data Hunter's database, offered to Claude as a marketplace plugin, covers three kinds of material according to its listing. The first is EU consolidated law, the second is case law from supreme and constitutional courts, and the third is official doctrine. The listing says this content comes from official registries.